# Walkthrough: registering your own CA certificate with an MCP tunnel

Suppose a platform team issues certificates from its own PKI and wants an MCP tunnel on Claude Platform (research preview) to use its CA. Registration goes through the Tunnels REST API at `/v1/tunnels`, the same API that creates, lists and archives tunnels and reveals or rotates the tunnel token.

**Step 1: inspect the certificate.** The upload is one PEM-encoded certificate no larger than 8 kB. The team confirms each property:

- `BasicConstraints` is present, says `CA:TRUE`, and is marked critical.
- `SubjectKeyIdentifier` is present.
- `keyCertSign` appears in `KeyUsage`.
- Today's date falls within the validity period.
- The key is RSA 2048-bit or ECDSA P-256 at minimum, and the signature is SHA-256 or stronger.

**Step 2: obtain a token.** The team exchanges its workload identity through Workload Identity Federation (WIF) for an access token scoped to `workspace:manage_tunnels`. An Admin API key cannot stand in for it.

**Step 3: send the request.** The request line and the three mandatory headers are shown here, and the body schema is in the Tunnels API reference.

```http
POST /v1/tunnels/{tunnel_id}/certificates
Authorization: Bearer <token>
anthropic-version: 2026-10-21
anthropic-beta: mcp-tunnels-2026-06-22
```

**Step 4: count the active CAs.** A tunnel holds at most two active CA certificates at a time. After this first upload, one slot remains. When the team later replaces its CA, the old and new certificates can both be active, which is what allows a rotation with zero downtime.